Expect added hosts to be off an MCP tunnel in Claude Enterprise for a while in one version of the certificate option change. They are taken away ahead of the install they belong to, that install goes next, and only then is the new install set up. They rejoin once the new install has passed its tool call test, with the new install serving as their first host. This is the order when the first install is removed early.